Staff at a publishing house complain that Claude's memory has stopped working outside Code in Claude Desktop since an update. The administrator of their third-party (3P) deployment never meant to disable it. He does recall blocking an old MCP server called `memory` long ago.

That old entry is the cause. In Claude Desktop v19.9903.0 (2026-12-10), an `mcp__memory` entry in the 3P setting `disabledBuiltinTools` began turning off Claude's memory outside Code. An entry that already existed to block an MCP server named `memory` has the same effect.

He searches `disabledBuiltinTools` for `mcp__memory`, because memory outside Code stays off while the entry is present, and he removes it if staff should have memory. An administrator with the opposite goal adds `mcp__memory` to the list on purpose to turn memory off outside Code.